In `error.details.error_code`, the value `baa_confirmation_required` tells you that your organization has a Business Associate Agreement (BAA). It appears when a Claude Admin API request to attach a customer-owned Amazon S3 bucket to a workspace fails under Enterprise Frontier Safeguards (EFS), which is in beta. Resolve it in the Claude Console: turn on EFS there and select the checkbox about protected health information. A separate value, `workspace_policy_violation`, means that your own organization's policy refuses the request, for example because the policy requires Anthropic Human Review.